With async tools turned on, an agent in Claude Managed Agents (beta) does not have to sit still while its tool calls run. It can keep working, and it can respond to messages, during that time. The option comes with a caution for the application on the other side of the session: async tools change how the client answers tool calls. Anthropic advises reading its guide "Async tools in Claude Managed Agents" before turning them on.